**A security reviewer interviews the operator of a self-hosted Managed Agents deployment**

The operator runs self-hosted Claude Managed Agents, so the service (API, agent loop, storage) and the sandboxes are both on the company's infrastructure.

**Reviewer:** Which security model governs this?

**Operator:** The one for self-hosted sandboxes, with two changes. First, the tasks that it gives to Anthropic are ours. We secure the server, we host memory stores, and we detect unusual usage, among other things.

**Reviewer:** And the second?

**Operator:** That model suggests a separate workspace and environment for each trust boundary. For us, every trust level must have a deployment of its own.

**Reviewer:** What counts as a deployment?

**Operator:** One or more servers, the database that they use, and our sandboxes. Two trust levels mean two such sets.

**Reviewer:** The agent has a `bash` tool. What restricts it?

**Operator:** Nothing inside the worker, which is the program that runs the agent's shell and file tools. The tool is a real shell. It can do what the worker process is permitted to do and reach what that process can reach on the network.

**Reviewer:** So a developer who starts a worker on a laptop exposes the laptop?

**Operator:** The agent's shell would have the worker's permissions there. Isolation depends on what the worker runs in, so a worker that someone starts personally goes in a disposable container or VM with nothing in it that we need to protect.

**Reviewer:** How do people get in without writing code?

**Operator:** Through the console on our server, a webpage served at the server's address. They sign in through our identity provider, and then they can create agents and run sessions.